# Troubleshooting Claude Desktop devices with an app-behavior-only profile

These entries cover devices whose MDM profile or registry policy sets only app-behavior keys (settings such as update policy, restart timing and network proxy) and leaves the rest of the configuration to other sources.

## The inference provider is unreachable after updating to 18.19841.0

**Cause:** before 18.19841.0, most app-behavior keys formed one group, and setting any of them in the profile made the app ignore other sources for the whole group. After the update, a value that was ignored can apply from the first launch. A local `egressProxyUrl` that points at a proxy that no longer works stops Claude Desktop from reaching the provider, if the profile sets neither that key nor a key that claims it as related.

**Fix:** remove `egressProxyUrl` from the local configuration, or set the proxy in the profile.

## A user turned off updates

**Cause:** the same change. A local `disableAutoUpdates` applies when the profile sets neither it nor a key that claims it, such as `releaseChannel`.

**Fix:** set the key in the profile, which stops every other source from changing it. Before updating more devices, check what the local configuration, bootstrap server and Enterprise Admin Console set for keys the profile omits. On versions before 18.19841.0, put every app-behavior key that you use in the profile.

## Sessions won't start and timing or proxy keys have no effect

**Cause:** the user named a server to run sessions in the editable local configuration. Claude Desktop refuses it, and most app-behavior keys stop applying, including update, restart and re-check timing and the proxy keys. `disableAutoUpdates`, `updateViaUpdatesHost` and `releaseChannel` still apply.

**Fix:** set the connection in the profile, or set `deploymentMode` to `1p` (4.16336.0 or later) on a device that only signs in to claude.ai.